The Denodo MCP Connector's OAuth bearer token mode is the second of the extension's three authentication modes for connecting Claude Desktop to a Denodo MCP Server. In this mode the user pastes in a static JWT, which serves as the bearer token. Automatic refresh is optional, and when it is used it works through a refresh token grant.